**Q: Updating a Zoom deal registration is a PUT, right? And I'd guess the operation is called something like updateDealReg?**

Neither guess matches. In the Zoom Commerce API, as listed in the partner-built Zoom plugin's Commerce reference (anthropics/knowledge-work-plugins), an existing deal registration is updated with PATCH, and the operation ID is `Updatesanexistingdealregistration`. The same path also supports GET:

```
GET   /commerce/deal_registrations/{dealRegKey}
PATCH /commerce/deal_registrations/{dealRegKey}
```

The GET operation, `getDealRegDetails`, gets the details of a deal registration by registration number. The PATCH operation updates an existing deal registration. Both belong to the Deal Registration tag, which has 5 operations in total.